A backfill script at a ferry operator asks for Claude spending from February 1, 2026, with no end date, expecting everything up to today. It runs in June, and the results stop in early March.

On the cost and usage endpoints of the Claude Enterprise Analytics API, leaving out `ending_at` sets it to the earlier of two moments: the current time, or 31 days after `starting_at`. For an old start date, the 31-day mark wins. For a recent one, the range runs to the current time, which can be later than the response's `data_refreshed_at` timestamp. Data after that timestamp is incomplete, and earlier data might be too.

The script should send `ending_at` explicitly and compare it with `data_refreshed_at`. These endpoints cover usage-based Enterprise plans (usage credits only on seat-based plans) and are legacy but supported; the Usage and Cost Analytics API is the choice for new integrations.